Retry later, cut the number of distinct schemas, or lower the sending pace: these are the responses when Claude Opus 5.6 or Claude Sonnet 5.6 rejects requests because the organization's time for compiling JSON output schemas is used up. The first two are the general fixes. The third is meant for Amazon Bedrock and Vertex AI, and for setups with HIPAA readiness or a customer-managed encryption key, where even one schema makes no guarantee and the error is more likely. The error code is `schema_compilation_rate_limit_exceeded`.